**Need a realistic mock of `usage` after a credited retry**

*Building fixtures. What do the token counters look like once fallback credit is redeemed?*

Fallback credit (beta, Claude Messages API) lets a retry after a refusal skip paying cache-write prices on the second model. When the token is redeemed, the credited tokens move out of `cache_creation_input_tokens` and into `cache_read_input_tokens`. A retry of a conversation with 100,000 cached tokens can look like this:

```json
{
  "usage": {
    "input_tokens": 32,
    "cache_creation_input_tokens": 0,
    "cache_read_input_tokens": 100000,
    "output_tokens": 264,
    "fallback_credit": { "status": { "type": "redeemed" } }
  }
}
```

Each model has its own prompt cache, so without the token those 100,000 tokens would be written to the fallback model's cache, and writes cost more than reads.